Rafael's Claude Code mod keeps a running count in its store. He needs one test that starts as though the count were already 7, and another that confirms the mod saved a new number.

No store runs during `claude plugin test`, so the test has to answer for it. For the first test, the `claude-code/testing` kit offers a ready-made mock that answers `$.store` from a store starting with the entries he passes:

```typescript
mock.store(on, { count: 7 })
```

Here `on` is the test function argument that registers stubs, the hooks that answer in Claude Code's place.

The second test needs a different approach. `mock.store` returns nothing, so it gives Rafael no object to inspect afterward. To check what his mod saved, he writes the two `store` stubs himself with `on`.